If the last button in the Claude Console organization deletion modal cannot be clicked, the confirmation phrase still needs to be entered. The Console Admin has to type the word "delete" followed by the organization's name, matching the "delete [your org name]" text that the modal shows. Doing so enables the button labeled "Delete this organization", which the Admin then clicks.